Linking a message from Anthropic to the Safety Cases it concerns means reading `case_ids`. The same record gives the text in `message`, the deadline in `respond_by`, the category in `kind` (such as `{"type": "response_requested"}`), plus `created_at`, `organization_id` and an `id` like `rvn_01Jt5Yw2MnQx8VbK4zRcHd6F`. In the beta Safety Cases API of the Compliance API, this record is a Safety Notice, with `type` set to `compliance_review_notice`. Its file form, the Safety Notice file, includes `schema_version` and has neither `type` nor `organization_id`.